While maintaining an older Model Context Protocol (MCP) server, Wen wants it to ask the client for working folders but only those under `/repos`. She starts drafting a filter argument for the request.

No such argument is defined. The request is `ListRootsRequest`, which a server sends to get root URIs (directories or files it can operate on) from the client. It has `method: "roots/list"` and an optional `params` object whose only member is an optional `_meta`. A request can leave `params` out altogether:

```json
{
  "id": "list-roots-example",
  "method": "roots/list"
}
```

Wen should drop the invented argument and narrow the returned list in her own code. `ListRootsRequest` is deprecated as of protocol version 2026-07-28, though it remains in the specification for at least twelve months.